**We have a slow MCP tool that takes five or six minutes, and our self-hosted Claude Managed Agents server stops waiting for it. Is that the 20-minute model timeout misbehaving?**

No, MCP tool calls have their own, shorter timeout. `limits.mcp_call_timeout` (`CMA_LIMITS__MCP_CALL_TIMEOUT`) is how long a single MCP tool call may run before the server gives up on it, and the default is `4m`. A call lasting five or six minutes goes past that.

The `20m` figure is the default of `limits.model_call_timeout`, which covers model calls. To give the tool more time, raise `limits.mcp_call_timeout` in the server's YAML settings file to a duration longer than the tool needs, then restart the servers.